A tutorial-writing agent first searches the web for reference material, then edits many files. Old file views are disposable, but the developer wants those early search findings available to the end, and has been pasting them back into the conversation by hand.

Context editing on the Claude API (beta, header `context-management-2025-06-27`) offers a direct setting. Its tool result clearing strategy, `clear_tool_uses_20250919`, removes old tool output from the history server-side and accepts `exclude_tools`, a list of tool names whose uses and results are never cleared. The option is unset by default, so no tool is protected by name until it is listed.

The Python value for `context_management` looks like this:

```python
context_management = {
    "edits": [
        {
            "type": "clear_tool_uses_20250919",
            "exclude_tools": ["web_search"],
        }
    ]
}
```

Output from the tool named `web_search` stays, preserving important context, while other tools' results remain eligible for clearing. The excluded results do continue to take up context.